Limiting where a new Google connector is available in Claude Tag needs attention before the credential is saved. With Google sign-in, the admin should check where a new connector applies before signing in. With a service account, that check belongs before the click on **Connect**. The timing matters because a service's first credential goes live across all workspaces and channels at the moment it is saved, whenever it is added from the **Claude's connectors** tab.